Midway through letting Claude search company knowledge, Dev, an Owner at a software startup named Northwind, realizes that documents and chat are not enough. His engineers rely on other tools too, and he would like the sidebar entry to carry the company's name.

Both are handled in the Owner setup of Claude enterprise search, available on Team and Enterprise plans. On the tool-connection step, Dev clicks "+ Add more" and picks either "Select another MCP", which opens the Connectors directory, or "+ Add custom connector". He clicks "Next" when the tools are in place. The last screen lets him edit the project name, which the left panel shows in the format "Ask [Name field]", so entering Northwind produces "Ask Northwind". He then enters a description and clicks "Finish set up."